A volunteer coordinator at a food bank re-enters the same shift details into a scheduling website every week and would like help that works on the site itself, inside the account she is already signed into. Claude in Chrome, a browser extension from Anthropic, is built for that kind of job. It lets Claude see the page she is on and act in it: clicking links, typing text, navigating from page to page, and filling out forms. Claude uses her existing logins, so it works inside the scheduling site as she is signed into it. She can open the schedule, describe the shifts, and have Claude move through the pages and complete the form fields.